Nothing changed in your shell or your scripts, yet Claude API calls made through a long-used login profile of the Anthropic CLI (`ant`) now fail to authenticate. A fresh sign-in comes before any deeper debugging here. The tokens that renew an interactive login stop working at a fixed point, and activity on the profile never postpones it. These are refresh tokens, and running `ant auth login` again is the first thing to do when they may have run out. One exception applies to the order of steps: on the Ruby gem, consult the Ruby SDK's guidance first.